**I'm asking Claude for five formats at once and dreading opening five files just to skim them. Is there an easier way to review everything?**

Yes. In the same Claude.ai prompt, ask Claude to begin by creating an interactive artifact that displays every output in one place. You can review the whole set there. Also request individual files for each format, so that you have separate deliverables to edit. You can attach screenshots too, and ask Claude to follow their design style in the artifact. For example:

```
First create an interactive artifact so I can review everything
in one place. Match the design style in the attached screenshots.
Also provide individual files for each format.
```